**Q: People in our agency keep clicking "Always allow" on Claude's web search prompt. As the Claude for Government admin, can I make the prompt come back every time?**

Yes. For most tools, a user who sees an approval prompt in Claude Desktop can choose **Always allow**, which suppresses that prompt for that user going forward. Three built-in tools have a sub-setting that overrides the choice:

| Card | Sub-setting |
|---|---|
| **Web search** | **Require approval for each search** |
| **Web fetch** | **Require approval for each fetch** |
| **Shell commands** | **Require approval for each command** |

For your case, turn on **Require approval for each search**. Once a sub-setting is on, **Always allow** no longer suppresses that tool's prompts.